Visibility and oversight across all automations is what a team gets from centralized management, audit trails and governance controls, according to one plugin listing in the Claude marketplace. The listing that makes this claim belongs to Tray.ai, a plugin that connects Claude to a user's applications for building and automating workflows.